**Could someone show a complete C# "hello" to Claude Opus 4.6 through Amazon Bedrock, usings included? I keep missing a namespace.**

Two namespaces cover it in Anthropic's C# SDK: `Anthropic.Bedrock` and `Anthropic.Models.Messages`.

```csharp
using Anthropic.Bedrock;
using Anthropic.Models.Messages;

AnthropicBedrockClient client = new(
    await AnthropicBedrockCredentialsHelper.FromEnv()
    ?? throw new InvalidOperationException("AWS credentials not configured.")
);

var response = await client.Messages.Create(new MessageCreateParams
{
    Model = "global.anthropic.claude-opus-4-6-v1",
    MaxTokens = 256,
    Messages = [new() { Role = Role.User, Content = "Hello, world" }],
});
```

The `AnthropicBedrockClient` is built from the result of `FromEnv()`, which you await. Watch the SDK version with this model: the latest SDK sends API version `2026-10-21` by default, and models numbered 4.6 or lower don't support it on Bedrock and can return a 400 error. Pin the last major SDK version before that change.